A `system.message` event sent to a Claude Managed Agents session has lasting effect. The instruction it carries governs the turn in which it is sent and every turn after that, so it is not a single-turn note. The event fills a gap left by the agent's own `system` field, which cannot change during a session. It is the Managed Agents form of mid-conversation system messages, a feature available on select Claude models.